**Finding the compartment ID in the Claude Console**

*I'm new to this. A colleague who manages our AWS KMS key asked me for our workspace's "compartment ID." Where in the Claude Console would I even look?*

It's on the Data retention page. Open https://platform.claude.com/data-controls/retention in the Claude Console and pick your workspace from the dropdown menu at the top of the page. Then look under **Encryption key** and copy the **Compartment ID**.

The compartment ID is how an AWS KMS key policy names a workspace when a customer-managed encryption key (CMEK) is limited to specific workspaces. If your colleague needs the IDs for several workspaces, select each one in the dropdown in turn and copy its value.